**Reading `stop_reason` on a `session.status_idle` event**

`stop_reason` on a `session.status_idle` event tells a Claude Managed Agents (beta) application why the session stopped. A `stop_reason.type` of `requires_action` means the session has nothing else to do and calls are still waiting on you. `stop_reason.event_ids` lists them, and the list mixes two kinds: calls that need a `user.tool_confirmation` and custom tool calls that need a custom tool result. To be notified when a session pauses for input, subscribe to webhooks. With async tools, this idle event might never come.